**Layout of the entity-compliance CSV export**

The CSV export of the entity-compliance skill, in Anthropic's claude-for-legal corporate-legal plugin, uses these columns:

```
Entity Name, Entity Type, State of Formation, Formation Date, Status,
Registered Agent, Jurisdiction, Qualification Type, Filing Type, Due Date,
Last Filed, Last Fee, Good Standing Confirmed, Notes
```

Each row stands for one filing in one jurisdiction. An entity therefore appears on multiple rows, one for every jurisdiction × filing type combination. The file comes from `/corporate-legal:entity-compliance --export`, where CSV is the default format.